**Decision Guide: Responding to an outreach-composer Approval Request**

Business owners using the outreach-composer skill in Anthropic's Small Business plugin (GitHub repository anthropics/knowledge-work-plugins) reach a decision point before any message is queued. The skill's output template tells Claude to present the sequence for approval first, laid out for an owner who reads message one closely and skims the others.

**If the sequence reads well and no contact warnings appear,** approve it so that it can be queued.

**If some contacts are marked inferred,** their addresses have not been verified. The skill tells Claude always to separate verified from inferred contacts in the approval, so the decision is not all-or-nothing. In the skill's sample batch, 3 of 12 contacts are inferred and the closing question is "Approve all 12, approve the 9 verified only, or make changes?" The sample warning recommends confirming the inferred addresses first, because bounces at volume hurt the sending domain for months, and the damage extends to the business's customer mail. The skill regards this domain-reputation risk as something an owner cannot be expected to know about, which is one of its reasons for the split.

**If the wording is wrong,** ask for changes. Claude is instructed to fold every correction into the shared voice profile file at `../../../shared/voice-profile.md` and to confirm in a single line. That line notes that the correction was recorded in the voice profile "so it won't come back." The skill says this clause makes it feel like it is learning, as opposed to being re-corrected every week.